The iteration workflow in the skill-creator guide (plugin-dev plugin, anthropics/claude-plugins-official) is a four-step procedure for improving a skill, a package that extends Claude's capabilities. SKILL.md is the skill's required instruction file, and bundled resources are its optional scripts, references and assets. The guide lists the steps in this order:

1. Use the skill on real tasks
2. Notice struggles or inefficiencies
3. Identify how SKILL.md or bundled resources should be updated
4. Implement changes and test again